To get Claude Code running on a remote machine from Claude Desktop's Code tab, a user takes three steps that together start an SSH session. First, the user opens the environment selector, which sits under the prompt box. The last step is choosing a folder on the remote machine. Between those two, the user selects an entry that may appear under "Other machines", and its label is "Add SSH connection".